**Q: Our router prompt says it must never answer and must always delegate. I assume that rule stays until the last subagent is folded in, right?**

A: No, in Anthropic's single-agent-loop-kit it goes at the first fold. A fold turns a subagent into a skill and tools inside the main agent, and the first one also converts the router into that main agent. From then on it may answer the user and call tools itself, so its "never answer, always delegate" rules are removed. The kit's fold step does not treat that removal as a separate experiment. It belongs to the same change as the first fold and is scored in the same eval run.